Once a podcast episode is published, the editing assistant behind it should stop offering its `trim_audio` tool. The Python developer knows which block to send but is hunting for where the SDK defines its type.

Mid-conversation tool changes are a beta feature, and the Claude SDKs type the `tool_addition` and `tool_removal` blocks on `client.beta.messages`. Make the request there, with one of the feature's beta headers:

```python
messages.append({"role": "system", "content": [
    {"type": "tool_removal", "tool": {"type": "tool_reference", "name": "trim_audio"}},
]})
response = client.beta.messages.create(
    model="claude-opus-5-6", max_tokens=1024,
    betas=["inline-tools-2026-09-15"],
    tools=tools, messages=messages,
)
```

A removal must sit immediately before an assistant message or come last in `messages`. On Bedrock Mantle and Vertex, the header has to be `mid-conversation-tool-changes-2026-07-01`. The example uses Claude Opus 5.6; Claude Sonnet 5 lacks the feature.